**Are my own skill names hidden in Claude Code cost telemetry?**

*I figured user-written skills get redacted to "custom" the way user-written agents do. So `skill.name` is useless for tracking our in-house skills, right?*

Not so. On the `claude_code.cost.usage` OpenTelemetry metric, user-defined skill names appear verbatim in `skill.name`, as do built-in, bundled, and official-marketplace plugin skills. Only skills from third-party plugins can be replaced, with `"third-party"`; from v2.1.348 even those can show verbatim when `OTEL_LOG_TOOL_DETAILS` is unset.

The attribute records whichever skill was active for the request. A skill becomes active through the Skill tool or a `/` command, and a spawned subagent inherits it, so that subagent's requests carry the same skill name. With no skill active, `skill.name` is absent.